**The `state` check on a Sign in with Claude callback**

`state` is a random value that your back end creates for each sign-in and stores with the user's browser session before redirecting to `auth.claude.com` (Step 1 of Sign in with Claude, in beta). The callback returns it, and the two must match. Take the expected value from the session of the browser that delivered the callback, never from a lookup keyed on the incoming `state`, since a forwarded link could then sign your user in as another person. In this Python check, `stored` holds the session's values and `params` the callback's query:

```python
if not secrets.compare_digest(
    params.get("state", "").encode(), stored["state"].encode()
):
    raise ValueError("state does not match")  # redirect to your error page
```